A message bubble drawn locally at send time has no server identity yet, while the events that Claude Managed Agents streams back are identified by an ID the server assigns. Updating the right bubble from pending to acknowledged requires pairing the two, and that pairing is left to the application. Two approaches are typical: rely on FIFO (first in, first out) ordering, or use the return value of `events.send()`. Either one connects the local bubble to its `event.id`.